**Q: I'm new to survival data. If my trial measures how long it takes until the disease progresses, how does the clinical-trial-protocol skill say to analyze it?**

Time to progression is a time-to-event endpoint. When such an endpoint is primary, Anthropic's clinical-trial-protocol skill (anthropics/life-sciences) specifies Cox regression in Section 9.4.2, written as:

```
h(t) = h0(t) × exp(Treatment + [Covariates])
```

The results to report are the hazard ratio (HR) with a 95% confidence interval, a p-value, Kaplan-Meier curves, a log-rank test and the median time-to-event. The skill also calls for a check of the proportional hazards assumption, done with Schoenfeld residuals.